**Why a new Claude Tag thread starts without your code**

Someone opens a thread in a channel, asks Claude for a code change, and finds that Claude has no checkout of the project even though an admin granted the GitHub repository. This is expected in Claude Tag: sessions start with zero repositories cloned. Two things trigger a clone: naming the repository in the request, or telling Claude in the thread which one to add. Mentioning it in the opening message is the habit to teach a team. What the admin set up is a bundle grant, which lets Claude use the repository in channels the bundle covers without cloning it automatically.